**Q: I do the bookkeeping for our firm and we're about to try Claude with Qonto. What tools does it actually have for invoices and credit notes?**

The Qonto plugin in the Claude marketplace offers Qonto MCP, which brings a Qonto business account into Claude. Its listed tools include seven for this work. Four concern client invoices: `create_client_invoice`, `get_client_invoice`, `change_client_invoice_status`, and `delete_client_invoice`. One concerns supplier invoices: `change_supplier_invoice_status`. Two concern credit notes: `create_credit_note` and `get_credit_note`.

In plain terms, the listing says that a connected Claude can issue and track client invoices and credit notes and review pending supplier invoices, with the same access you already have in the Qonto app.